Cache Diagnostics on the Claude API shows what changed when prompt cache reads drop for no visible cause. It complements the basic check, which is to look at usage data: usage is how cache hits are verified. Reviewing the code cannot confirm that requests are hitting the cache, so verification starts with usage and turns to Cache Diagnostics when the reads fall without an obvious explanation.